Server-side fallback (beta on the Claude API) retries a refused request on another model, and two kinds of attempt are always billed. The first is the attempt that answered the request. The second is an attempt that declined partway through its output. For that partial attempt, the charge includes output that a non-streaming response leaves out, so text absent from the returned message can still cost money.